# Code review: a first-draft `url_policy` for the browser toolset

This draft checks `navigate` addresses for the Anthropic Python SDK's browser toolset (`browser_toolset_20260801`, used through `client.beta.messages`). A `url_policy` refuses an address by raising `ToolError`.

```py
from urllib.parse import urlsplit
from anthropic.tools import ToolError
from anthropic.tools.browser import BetaURLContext

def policy(_context: BetaURLContext, url: str) -> None:
    if url.startswith("file:"):
        raise ToolError("blocked: file address")
    if urlsplit(url).hostname != "example.com":
        raise ToolError(f"blocked: {url} is not on an allowed host")
```

**The draft assumes clean input.** The toolset hands over the model's string untouched, with no trimming, no normalization and no scheme added.

**Whitespace defeats the scheme test.** An address such as `" file:"` gets past the `startswith` line, yet a browser, or a `strip()` in the driver, drops the leading space before the scheme is read. Refuse whitespace and control characters first:

```py
import re

if re.search(r"[\s\x00-\x1f\x7f]", url):
    raise ToolError("blocked: the address contains whitespace or a control character")
```

**The parsed address is not the one the browser opens.** A missing scheme means `https://`, and a backslash reads as a slash. Apply both rules before parsing, lowercase the hostname, and require `http` or `https`:

```py
with_scheme = url if re.match(r"[a-z][a-z0-9+.-]*:", url, re.I) else f"https://{url}"
parts = urlsplit(with_scheme.replace("\\", "/"))
host = (parts.hostname or "").lower()
if parts.scheme not in ("http", "https") or host != "example.com":
    raise ToolError(f"blocked: {url} is not on an allowed host")
```

No `try` block is needed around `urlsplit`, because a parse error raises and an exception from the policy refuses the navigation.

**Remaining gap.** These fixes follow the SDK's example policy, which is not production grade. With this scheme pattern, a bare `localhost:3000` is read as a scheme and refused. Before production, the policy must parse addresses as a browser does and handle the many ways one host or IP address can be spelled.